Mei, a backend engineer at a recruiting agency, has the body of her request for Zoom credentials ready. She still has to work out how her server identifies itself and labels what it is sending.

The server-side token-exchange example in the Zoom plugin's PKCE guide (Anthropic's knowledge-work-plugins repository) sets two headers on the POST to `https://zoom.us/oauth/token`. PKCE, or Proof Key for Code Exchange, is an OAuth 2.0 security extension, and this example still sends the client credentials alongside it.

`Content-Type` is `application/x-www-form-urlencoded`, matching the form-encoded body. `Authorization` uses the Basic scheme, and its value is the base64 encoding of `ZOOM_CLIENT_ID:ZOOM_CLIENT_SECRET`, the two values joined by a colon:

```javascript
headers: {
  'Authorization': `Basic ${Buffer.from(
    `${process.env.ZOOM_CLIENT_ID}:${process.env.ZOOM_CLIENT_SECRET}`
  ).toString('base64')}`,
  'Content-Type': 'application/x-www-form-urlencoded'
}
```